Kwame manages developer tooling at a publisher and wants the mobile team to have its own Claude Code setup. His script first tried a `create` call and then an `update` call for the team's group, and he could find neither method in the Anthropic Python SDK.

The method he needs is named `set`. In the beta organization API, `client.beta.organization.claude_code.managed_settings.rbac_groups.set(rbac_group_id, **params)` writes Claude Code managed settings for one RBAC (role-based access control) group. It sends POST /v1/organizations/claude_code/managed_settings/rbac_groups/{rbac_group_id}. Reading them back uses `rbac_groups.retrieve(rbac_group_id)`, a GET on the same path.

```python
def write_group_settings(client, rbac_group_id, **params):
    groups = client.beta.organization.claude_code.managed_settings.rbac_groups
    groups.set(rbac_group_id, **params)
    return groups.retrieve(rbac_group_id)
```

The return type of both `set` and `retrieve` is `BetaClaudeCodeRBACGroupManagedSettings`.